**May a sandboxed agent refresh its own customer token?**

No. An agent in a sandbox that calls Claude for a Linked billing customer receives the access token only. The refresh token stays outside, with the back end, which performs each refresh and delivers the resulting access token to the sandbox. Some reading comes before this setup, which relies on the Claude Platform OAuth Beta Service, and your Anthropic account team handles questions about it. The required text is section 4.1(b) of the Linked Billing Beta Terms.